Lena, a data engineer, wants to see what her review agent says and which tools it tries while it works. At the end she needs the parsed answer and an identifier for continuing next week.

The `run_review` runner in the Claude Cookbook's scheduled repository reviewer does this with `query` from the Claude Agent SDK for Python:

```python
async for message in query(prompt=prompt, options=options):
    match message:
        case AssistantMessage(content=blocks):
            for block in blocks:
                match block:
                    case TextBlock(text=text):
                        print(text.strip())
                    case ToolUseBlock(name=tool_name):
                        outcome.tools_attempted.append(tool_name)
        case ResultMessage() as result:
            outcome.session_id = result.session_id
            if isinstance(result.structured_output, dict):
                outcome.payload = result.structured_output
```

In this shortened version, `options` is a `ClaudeAgentOptions` object and `outcome` is the recipe's own dataclass for run results. `AssistantMessage` content blocks supply the text to print and the names of the tools the agent reaches for. The final `ResultMessage` supplies `session_id`, which the next run resumes, and `structured_output`, the schema-validated reply.